Working without an SDK, a developer of a podcast show-notes tool must write a small parser for the live feed coming from a Claude Managed Agents session, and needs to know what each message looks like. The feed is the server-sent events (SSE) stream at `GET /v1/sessions/$SESSION_ID/events/stream`, called with the beta header `managed-agents-2026-04-01`. Every message has two lines. The `event:` line names the event type, and the `data:` line carries JSON that includes `type`, an `id` prefixed `sevt_`, and `processed_at`:

```
event: session.status_running
data: {"type":"session.status_running","id":"sevt_...","processed_at":"..."}
```

The type appears twice, once on the `event:` line and again in the JSON's `type` field, so the parser can branch on either. The `sevt_` ID is worth keeping, since confirming a paused tool call means sending that event's `id` back as `tool_use_id`.